Your script creates a session on a self-hosted Claude Managed Agents server, but a teammate looking in the browser can't see it. If the script authenticated with the server API key, that is expected for anyone who isn't an administrator, because such sessions are shown to administrators alone. An administrator can watch it by opening the console on the server, choosing **Sessions**, and selecting that session.